The formal FDA/NIH template for IND and IDE protocols, meaning Investigational New Drug and Investigational Device Exemption protocols, is the format that Claude follows when it drafts a full trial protocol with the sample skill made for regulatory affairs professionals. What comes out is a complete but initial draft for a phase 2 or phase 3 trial. The skill that produces it is the Clinical Trial Protocol Draft Generation demo skill.